Choosing a figure for a Claude API limit increase is easier with evidence of current use. A developer would want to see when traffic may be peaking, how much room remains for growth, and how the caching rate could be improved. Two dedicated rate limit charts answer those questions, and they appear alongside the token and request charts on the **Usage** page of the Claude Console (platform.claude.com/spending/api-usage).